**Q: We've had good results using cheap workers for fact-finding in Claude Managed Agents. Now I want to analyze documents where small nuances of wording matter. Same setup?**

That job is a poor fit for the orchestrator pattern. In that pattern the frontier model plans and synthesizes but never sees the raw material; it receives only the distilled findings that cheap workers report back. Fact-finding tolerates that. Subtle document analysis needs frontier judgment applied to the raw text itself, and a cheap reader model may summarize away exactly what mattered. Ask where the judgment is needed. If it lies in planning and synthesis, the split suits the task. If it lies in reading the material, the frontier model needs to do that reading.